Top-level token counts should not be the only thing read for a Claude API request that runs a server-side step such as compaction. The tokens of that step are listed separately in the response's usage data, so a developer measuring cost from application logs needs to add up the itemized entries. Those entries appear under `usage.iterations`, in responses that carry the field, and their sum is the figure to use for the request.